**Q: Who is the Foundation tier for?**

In Anthropic's guide "Zero Trust for AI Agents", Foundation is the lowest of three capability tiers, below Enterprise and Advanced. It represents the minimum viable security appropriate for smaller deployments or initial implementations, and it serves as the entry into solid Zero Trust agentic practices. Depending on an organization's size and needs, Foundation might meet its risk tolerance on its own. The guide cautions, though, that for most it will only satisfy the risk requirements of small businesses and teams. Organizations operating at any significant scale are pointed to the Enterprise tier as their target maturity level.